A wait of a few hours is possible the first time a large React design system is published from Claude Code to claude.ai, since each component gets verified on that run. The same run prompts you to confirm a name and returns the link to a newly created Design System artifact, which stays private to you until shared. This is how `/design-sync` behaves in a repository that has never been synced.